**Q: Is there anything in Anthropic's plugin repos about meeting participants who open a Zoom App without having authorized it?**

Yes. Anthropic's knowledge-work-plugins repository on GitHub has a Zoom plugin in its `partner-built` folder, and that plugin's `zoom-apps-sdk` skill includes a Guest Mode example. The file is `partner-built/zoom-plugin/skills/zoom-apps-sdk/examples/guest-mode.md`. Its stated purpose is to "Handle unauthenticated meeting participants who haven't authorized your app." The example describes the three authorization states a participant can be in, shows how to detect the current state and how to prompt for authorization, and gives a UI pattern with a view for each state. The Zoom plugin as a whole is a Claude plugin for planning, building, and debugging Zoom integrations.